**Design note: one model registry for a service that runs Claude Opus 5 on several platforms**

Our summarization service reaches Claude Opus 5 through more than one platform, so every model identifier lives in a single Python mapping:

```python
OPUS_5_IDS = {
    "claude_api": "claude-opus-5",
    "bedrock": "anthropic.claude-opus-5",
    "bedrock_runtime": "global.anthropic.claude-opus-5",
    "foundry": "claude-opus-5",
}
```

*Naming.* The strings differ by platform, and Claude's naming scheme has three ideas in it: model IDs, aliases and pinned snapshots. Anyone editing the mapping should first read "Model IDs and versioning" at https://platform.claude.com/docs/en/about-claude/models/model-ids-and-versions, which describes how each one works. We do not guess from the look of a string which kind it is.

*Lifecycle.* Claude Opus 5 was released on July 24, 2026. Its status is Active (legacy), and its retirement is not sooner than July 24, 2027. The registry stores no copy of that status. The owner checks the Model deprecations page, https://platform.claude.com/docs/en/about-claude/model-deprecations, which gives lifecycle status and retirement commitments for every Claude model. The same check therefore applies to any other model we add, including Claude Opus 5.6, the current Opus model.

*Cost.* Base rates for Claude Opus 5 are $5 per million input tokens and $25 per million output tokens. We rejected a shared "cache read percentage" constant because cache reads are priced differently by model: 10% of base input on Claude Opus 5 and 5% on Claude Opus 5.6. Cost dashboards take their caching rates and batch discounts from the full price list at https://platform.claude.com/docs/en/about-claude/pricing.